After a bakery-ordering assistant moved to a partner cloud, a diagnostic header stopped showing up, and the developer concluded that the lost-reasoning problem had fixed itself. The conclusion does not follow. The header, `anthropic-thinking-prefix-mismatch`, sometimes explains why a `thinking` block failed the preserved-thinking check on models such as Claude Fable 5.1. Its absence means "no diagnosis", not "no break", and a partner cloud's proxy is not guaranteed to forward it.

Even a header that arrives may say little. The detail (kind, pattern, changed path) is given only for blocks that the developer's own organization created; for other blocks the header carries only the bare fact. Anthropic has not published the header, and it may change or stop without notice. A diff of consecutive requests still works here, because it reads only what the assistant sent.